**What contributes to the token total of an async request**

The input of a Claude Messages API conversation with async tools holds more than the text you wrote. The API adds its own text to results, the wait tool is declared in `tools`, and Claude may still receive a call after a compaction summary. To get a number that covers all three, use token counting, which handles async tools under the rules that apply to a Messages request.